A customer of a 3D rendering studio cancels a render from the chat, closes the tab and returns the next morning to the same conversation. Claude doesn't move on. It waits for the render that was killed yesterday.

The render was an async tool call, and its latest result in the stored conversation still says `running`. The Claude API never requires such a call to end, so leaving it open is allowed. The trouble appears when the conversation is sent again: Claude might wait for a result that will never come.

Whenever the application stops work on a conversation, for example on a user cancel or a process shutdown, it should end the running call with a result whose `status` is `failed`. The exception is a call whose real outcome can still be delivered. If the render had kept going and would finish later, the studio could send that outcome instead.